**Q: What exactly has to happen before a script stops counting as open?**

In a Claude Managed Agents session with async tools (beta, select models), a script is the short code that the agent writes to call its tools. It stays open until either of these is true:

- The server ends the script.
- The script's code has completed, and none of its calls is open.

The second path needs both parts. A call is open until it has a result, so a script whose code has finished is still open if even one of its calls has no result yet. Likewise, a script whose calls all have results remains open while its code has not completed, unless the server ends it.